**Case study: a museum catalogs 450 scanned ledger pages with the Claude API**

A museum volunteer had 450 PDF pages from a shipping ledger and wanted Claude to list every vessel mentioned. Her first plan was one request holding everything. Four checks shaped the final plan.

She began with the model. The context window, which holds both the request and the response, is 1M tokens on most Claude models and 200k tokens on others. She looked up the window and output limit of each candidate in the "All models" table of the Claude Platform documentation.

Window size also settled the page cap. One request may contain up to 600 images or PDF pages, but only 100 on a model with a 200k-token window. Her 450 pages were under the first cap and would need at least five requests under the second. She noted as well that large documents or many images might reach request size limits before the token limit.

Price came third. She ran the draft request through the token counting API, which estimates a request before it is sent. The estimate mattered for one candidate: long-context requests are billed at standard pricing, except on Claude Haiku 5.5, where a prompt exceeding 100,000 tokens costs more.

The last check concerned quality. Fitting inside the window doesn't make extra content helpful, since accuracy and recall degrade as token count grows (context rot). She removed blank pages and duplicate scans, then sent the remaining pages in groups by year.